**Q: I'm reviewing a teammate's Zoom Team Chat bot and want a checklist. What good habits does the Node.js quickstart sample demonstrate?**

The Team Chat samples reference in the Zoom plugin for Claude (part of Anthropic's knowledge-work-plugins repository) draws five best practices from Zoom's chatbot-nodejs-quickstart:

- Verify the signature on all webhooks, the requests that deliver events to the bot.
- Keep credentials in environment variables.
- Use a modular route structure.
- Handle errors with try/catch.
- Respond to a webhook immediately with status 200.

Several of these are visible in the quickstart's layout. Signature verification has its own file, `utils/validation.js`, the `routes/` folder separates webhook handling from the OAuth flow, and `.env.example` covers the environment variables.